Anthropic's `k12-lesson-differentiation` skill lists the math figures worth drawing with a Python script: coordinate planes, number lines, grid or dot paper, bar and line charts, fraction bars, clock faces, labelled shapes, circles and angles. Claude is told to draw them in black on white so they photocopy. Grid cells are square and at least a quarter inch, so −8 to 8 needs about 4 inches. A number line students mark runs most of the page's width, and a figure students plot or mark on is drawn blank.